**Q: Exact criteria for a suspected duplicate in Xero under month-end-prep?**

All four of these must hold before the month-end-prep skill in Anthropic's Small Business plugin flags a pair of Xero bills or invoices:

1. The `contact.name` (supplier or customer) is the same.
2. The `total` is the same, within 0.01 in the business currency.
3. The two documents are dated within 5 calendar days of each other.
4. Both are unpaid (status `AUTHORISED`), or one is unpaid and one was paid within the window.

Flagged pairs are presented to the owner exactly as on the skill's QuickBooks path. The usual false positive is recurring weekly bills from the same supplier.